So that Claude Code's boundaries are in place the moment a group gains access, a Claude Enterprise admin brings in the platform lead while making the grant, not afterward. The grant itself goes through the organization's roles, as it does for every surface where members use Claude. The boundaries, covering which files, commands and network destinations Claude Code can reach, are the platform lead's responsibility and live in Claude Code managed settings.